**High-volume desktop jobs on Claude Opus 4.7**

*We have one interactive assistant and one overnight queue with thousands of small UI chores, both on Opus 4.7. Same effort level for each?*

Different levels suit them. Claude Opus 4.7 supports computer use only through the `computer_20251124` tool version, which requires a beta header, and Anthropic's internal benchmarking of that tool suggests two `effort` settings. Use `high` as the default, which fits your interactive assistant. Use `low` for workloads where throughput or cost matters most, which describes the overnight queue.

These suggestions are specific to Claude Opus 4.7 with `computer_20251124`. Claude Sonnet 4.6 and Claude Opus 4.6 use the same tool version, but their suggested default is `medium`.